**Reducing permission prompts for a skill**

To cut down the permission prompts that come up for a Claude Code skill, an author can pre-approve tools for that particular skill in the YAML frontmatter of its `SKILL.md` file. Anthropic's example-command skill, found in the example-plugin, does this for Read, Glob, Grep and Bash. The frontmatter field that carries the list of pre-approved tools is `allowed-tools`, and the example-command line reads:

```yaml
allowed-tools: [Read, Glob, Grep, Bash]
```